`messages.create` and `messages.countTokens` are two separate IAM permissions on Claude Models on Google Cloud (Anthropic managed). The first authorizes sending a message with `POST /v1/messages`. The second authorizes counting tokens with `POST /v1/messages/count_tokens`. Among the predefined roles, Admin (`roles/claude.admin`) and User (`roles/claude.user`) hold both, and Viewer (`roles/claude.viewer`) holds neither.